Halfway through importing a year of Claude events into a search index, a job at a real-estate platform hits a 5xx error. Fearing that its position is now spent, the developer has it start again from the first page.

The restart is unnecessary. In the Compliance API, a cursor or page token from a successfully returned page stays valid, and a failed request, whether a 5xx, a timeout, or a network error, does not move the position forward. The job can repeat the identical request with the identical `after_id`.

It should switch to the next cursor only once the page that cursor points past has been stored. One exception applies over longer pauses: page tokens on the local session endpoints, where a pass through the pages should be completed within 24 hours.